**`data` and `next_page`: the List External Storage response**

List External Storage, the Claude API's beta endpoint at `GET /v1/organizations/external_storage`, responds with an object containing two fields. `data` is an array of `BetaExternalStorage` objects, which represent the organization's External Storage. `next_page` is either a string or null: a string is an opaque cursor for the following page, and null signals that there are no more results.

```json
{
  "data": [],
  "next_page": null
}
```